A museum's Ruby web app rebuilds the same assistant settings (model, instructions, tools) inside every request handler, and the copies have drifted apart. Claude Managed Agents keeps those settings in one agent, a reusable and versioned object that is created once during setup and referenced by ID afterwards.

```ruby
require "anthropic"

client = Anthropic::Client.new
agent = client.beta.agents.create(
  name: "Exhibit Label Writer",
  model: :"claude-opus-5-6",
  system_: "You draft short exhibit labels.",
  tools: [
    {
      type: "agent_toolset_20260401",
      default_config: {permission_policy: {type: "auto"}},
      configs: [
        {name: "web_fetch", enabled: false},
        {name: "web_search", enabled: false}
      ]
    }
  ]
)
```

Two details are particular to the Ruby SDK. The model is written here as a Symbol, and the prompt keyword is `system_` with a trailing underscore, which avoids shadowing `Kernel#system`. The returned object carries an `id` and a `version`. The app stores the ID, passes it to each `client.beta.sessions.create` call, and keeps `agents.create` out of the request path.